The response window for a Safety Case in Enterprise Frontier Safeguards (beta) is 7 calendar days, and it applies to your write, not to Anthropic's read. A Safety Case asks your team to investigate a set of messages, and a response file in the Case bucket reports the result. Because Anthropic checks `review-responses/` on a schedule, it may read your file after the window has ended. The file still counts, provided that it is valid and was written within the 7 days.